**`claude_project_tags_updated` and its sibling type**

`claude_project_tags_updated` is the `type` of the activity that an organization's Compliance API Activity Feed gains when a Claude Admin API request sets or removes tags on a project. Adding a value to a tag key's list yields `claude_project_tag_key_values_updated` instead. One request that changes something adds one activity. A gap is possible: if a request returns a `503` error but did make the change, the feed might have no activity for it. Project tags are in beta.